**I've got Compliance API session records mixed together in one table. How do I tell local from remote?**

Check the ID prefix or the `product_surface` field, which identifies the product that the session came from.

Local sessions, which run on users' machines, have IDs that begin with `clls_`. Their `product_surface` is `cowork`, `claude_code`, `claude_science`, `claude_in_chrome`, or a value that starts with `office_agents`.

Remote sessions, returned by the cloud-side endpoint family, have IDs that begin with `cse_`. Their `product_surface` is `cowork_remote`, `claude_tag`, or `claude_projects`.

Cowork appears in both families under different values, `cowork` and `cowork_remote`. These endpoints are for Claude Enterprise organizations only. Coverage is stable for Cowork, Claude Code, and Claude for Microsoft 365, and in beta for the other products.